Version 2.0.0 of a transit authority's writing package has a broken command, and Hye-jin wants to restore the earlier content. She worries that the portal will refuse anything that looks older than what is already there.

Claude for Government matches plugins by name, not version number. An uploaded archive whose manifest `name` matches a plugin already added replaces that plugin, whatever the two versions say. The earlier content can therefore go back through **Add plugins** on the **Plugins** card, under **Settings > Config**.

She should still give the upload a new `version`, so that older Claude Desktop versions pick it up. In the earlier package she edits the manifest, `.claude-plugin/plugin.json`:

```json
{"name": "acme-skills", "version": "2.0.1", "description": "Agency writing skills"}
```

The same rule means that an unrelated archive sharing the `name` would also replace the plugin.